**quote-build's release gate**

The `quote-build` skill in Anthropic's Claude for Manufacturing plugin opens its approval rules with "Nothing reaches a customer without the estimator releasing it." The quote is drafted, shown with its cost basis, and sent by a person. In Chain 1, the plugin's gated sequence of steps that includes quoting, this release is the fourth gate and sits at step 11. Every revision passes through that same gate, because a second version of an approved quote is not pre-approved.